A platform engineer owns a service that is about to go through an AI-assisted security review. He dreads a pile of isolated code warnings with no context and no help in fixing them.

Booz Allen, which used Claude Mythos Preview through Anthropic's Project Glasswing program, reported a different experience. In Anthropic's article of October 6, 2026, Sahil Sanghvi, Vice President of AI Engineering at Booz Allen, said: "Mythos was surprising in its ability to reason across boundaries rather than only identify isolated code issues." According to Sanghvi, it helped connect application behavior, configuration, identity, permissions and deployment context into coherent security hypotheses.

The work also moved from discovery to remediation faster than Sanghvi's team expected. The model helped draft fixes and assemble evidence for the engineers who owned the affected systems, which is the position this platform engineer is in.